Portfolio-rebalance-review, a skill in Anthropic's Claude for Financial Advisors plugin, treats the current-against-proposed comparison as a direction the advisor asks for, not as part of the standard pass. Running it saves the proposed book (the holdings after the draft rebalance) as a portfolio of its own, and accepting the offer counts as the advisor's agreement to that save. The allocation Before / After comparison is different: it is written without any save.